The "no subject yet" state on a Claude Tag channel page means the Slack channel has not been given a federated-access subject, the `sub` value that names its agent in the identity tokens Claude presents to connected systems. Some channels get a subject only at their first session; a private channel shared across workspaces in an Enterprise Grid is one example. The remedy is to mention `@Claude` in the channel and then reload the channel's page in the console.